**Diagnosing a `refusal` that got past the safety net**

An application set up to hand declined requests to a second model still receives `stop_reason: "refusal"` from the Claude API. The response is where to find out why. Suspect first that all the models said no, as that is the most frequent cause. Next in likelihood come a category that server-side fallback excludes, a category for which `"default"` routing has no model, a second model that couldn't run, and finally a request sent without fallback. A manual retry on another model follows only when the refusal category permits one. The mechanism being debugged here is fallback.